User profile IDs travel with each request in a customer-linked Enterprise Frontier Safeguards (EFS) setup on Claude Platform. The company has onboarded the customer and Anthropic has approved their user profile. From then on, any request made for that customer through their linked workspace should include that profile's ID. Test requests sent before launch follow the same rule as the real traffic that comes after them.